An indie record label's agent prepares an album release: metadata, credits, artwork sizes and store descriptions. Halfway through, it can't tell which of two release dates is final, and one artwork file won't open. Previously the whole job halted.

For Claude Fable 5.1, the recommended "Delivering work" system prompt block sets an order of operations:

```text
If a question comes up partway, first do everything that doesn't depend on the answer; then state the assumption you made, or — when going ahead on a wrong guess would be unsafe or would make the work useless — put the question at the end of a turn that also delivers that progress. If one part turns out to be blocked, complete every other part in full and say exactly what you left out and why — the whole task is the deliverable, and scaling it down is the user's call, not yours.
```

Credits and descriptions get finished first. The date then becomes a stated assumption, or a closing question if a wrong guess would be unsafe or ruin the work. The artwork is reported as omitted, with the reason, and everything else arrives complete.